Before she writes an onboarding guide for new analysts, a training coordinator at an asset manager needs an exact inventory of what a finance connector adds to Claude. A vague summary will not do, because the guide has to spell each name correctly.

The connector in question is the Hebbia MCP server, and Hebbia's page in the Claude marketplace names the six tools it provides:

```
list_organizations
list_projects
list_sources
ask_project
ask_sources
ping
```

Three of the names begin with `list_` and refer to organizations, projects and sources. Two begin with `ask_`: the singular `ask_project` and the plural `ask_sources`. The sixth is `ping`. She copies all six into her guide under a heading for Hebbia and checks the underscores and plural endings against the marketplace page.